**I'm on call this week and would love to just ask Claude which Sumo Logic alerts matter instead of clicking around. What can it filter on?**

The Alerts capability of the Sumo Logic plugin for Claude searches and retrieves alerts by three criteria: status, severity and monitor name. You could ask for alerts at a certain severity, alerts in a certain status, or alerts that belong to a monitor you name. Two tools back this capability. `alerts___alertsSearch` does the searching, and `alerts___alertsReadById` reads an alert by its ID. These are the only two tools that the plugin lists under the `alerts` prefix.